Rehearsing the full domain lifecycle does not have to cost money or reach a real registry. A free, isolated sandbox key makes that rehearsal possible, and users of the official Porkbun MCP server can mint one. The server is listed in the Claude marketplace as the Porkbun plugin and exposes the Porkbun v3 API to AI agents.